The Consumers collection in the Anthropic Privacy Center includes four articles on exporting and removing data for the Claude Free, Pro and Max plans. "Export your Claude data" covers export. "Deleting Claude accounts" covers account removal. "How can I delete or rename a conversation?" deals with individual conversations, and "Can you delete data sent via Claude?" takes up whether submitted data can be deleted.